**We're building a local events assistant on Claude Managed Agents and want searches to reflect where our users are. What do I pass, and what could get it refused?**

Add a `user_location` object to the `web_search` entry in the agent toolset's `configs`. Its fields are the same as those of the Messages API `user_location` parameter. In Python:

```python
{
    "name": "web_search",
    "user_location": {
        "type": "approximate",
        "country": "US",
        "timezone": "America/Los_Angeles",
    },
}
```

Two values are checked, and either can cause the API to reject the request. The `timezone` has to be a valid IANA time zone name. The `country` has to be one that the search provider supports; otherwise the message ends in `user_location.country: not a country the search provider supports`. The setting is for `web_search` only.